devextreme-datagrid is the skill for the DevExtreme DataGrid component, identified as dxDataGrid, in the Dx Devextreme plugin that DevExpress offers in the Claude marketplace. It helps developers use DataGrid in Angular, React, Vue, jQuery and ASP.NET Core Controls. The skill is meant to be used when someone asks about matters such as DataGrid configuration, columns or data binding.